# Worked Example: Using the Learner Workbook in a Staff Session

Maria, an instructional coach, has been asked to lead an AI Fluency session for the teachers at her elementary school. She uses the kit in the Claude Academy course "AI Fluency for pK-12: Train the Trainer", which gathers what a facilitator needs for a session with pK-12 educators.

**Review.** Maria blocks out about 10 minutes, the estimated time for looking over the kit.

**Planning the teachers' part.** She wants her colleagues to do more than watch slides. The kit's learner workbook fits that aim, because it is a hands-on companion meant to be handed to teachers so they can practice the 4Ds themselves. She finds it in the last lesson of the course and gives it to the participants.

**During the session.** While Maria presents, the teachers follow along in the workbook. They go over the key points and work through the exercises as the workshop progresses.

**At the close.** One teacher asks whether his answers can leave the room with him. Maria explains that participants can either download their workbook responses or print them, and keep them after the session.

**A question about origins.** Another teacher asks who published the material. Maria answers that the kit is copyright 2026 Anthropic and the American Federation of Teachers, and that its license is CC BY-NC-SA 4.0.